# Maintainer's log: four edits and what `ant apply` did with each

The project declares Claude API resources as files and syncs them with `ant apply` (`ant` CLI 1.30.0 or later). The lockfile, `claude-lock.json`, lists the tracked resources. An agent in `agents/reviewer.md` lists `../skills/pr-summary` under `skills`, and a deployment in `deployments/nightly.md` has `agent: ../agents/reviewer.md`.

**Monday: reworded the skill.** One run was enough. Agent and skill references written as paths are pinned to the version just applied, so the reviewer was updated along with the skill, and the deployment that references the reviewer was updated too.

**Tuesday: added `memory_stores/review-notes.yaml`.** I ran `ant apply` with no arguments. That form reconciles every file in the lockfile. Since I was at a terminal, it also listed the new file as an untracked resource file under the lockfile's directory and offered to add it.

**Wednesday: removed a field from a resource file.** The result depends on the API. If the field can be cleared, reapplying clears it on the resource. If it can't, the current value stays, and the same holds for any field the file never set. Before approving, I ran `ant apply --dry-run`, which prints the field-by-field diff and changes nothing.

**Thursday: renamed `environments/cloud.yaml` to `environments/review.yaml`** and fixed the deployment's `environment_id` path. The rename declared a new environment. The old one remained, because a file that disappears only produces a warning and its resource is left in place. To remove the leftover I ran:

```bash
ant apply --prune
```

The old environment was archived. Had the leftover been a skill, `--prune` would have deleted it.